**Q: My Claude API chat ran fine for several turns, then I got a 400 saying the effort "differs from" the one "in effect before it". What triggers that?**

A per-message effort change triggers it, meaning an effort level set partway through the conversation. When thinking is off and such a change sets a different level, a model with this restriction returns a 400 `invalid_request_error`:

```text
messages.{i}: output_config.effort '{level}' differs from the '{current}' in effect before it; effort cannot change when thinking is disabled on this model. Use effort '{current}', or enable thinking.
```

In the template, `messages.{i}` points to the message, `{level}` is the new effort, and `{current}` is the effort that applied before it. "Thinking is disabled" covers both the `"disabled"` and `"between_tools"` thinking types. Take the change out, or use adaptive thinking.